Seven draft emails sit in the outbox of a developer at a furniture manufacturer. Each asks an admin of a different linked organization to switch on programmatic access to activity events, so that an internal usage dashboard can read them. The manufacturer is on Claude Enterprise.

One message is enough. The dashboard needs the Compliance API, whose Activity Feed records who did what and when. On Claude Enterprise, the primary owner enables the Compliance API for every linked organization at once, so it isn't switched on organization by organization.

The recipient changes if the company is under Centralized Management. In that arrangement, a parent organization owner is the person who enables the Compliance API. The developer should check which arrangement applies, discard the seven drafts, and send a single request to the primary owner or to a parent organization owner.